A fitness-coaching app was built against the Claude API, and a large gym chain now wants it hosted on Microsoft Foundry. The developer wonders whether the beta features the app relies on have Foundry-specific names that need a lookup table.

No lookup table is needed, because a Claude beta has one name on every platform that accepts it. Two other things do vary: whether a given platform accepts a given beta at all, and how the name is sent. Microsoft Foundry reads beta names from the `anthropic-beta` header, exactly as the Claude API does. So do Claude Platform on AWS, Google Cloud and Claude in Amazon Bedrock on `bedrock-mantle` endpoints. Amazon Bedrock's InvokeModel API differs and reads them from the request body.

The developer keeps the header code and checks each beta against the Beta headers page, under "Beta features on other platforms", before relying on it.